**Q: I've connected a bunch of apps to Claude and I let it search the web freely. Could that be why I'm burning through my allowance?**

It can contribute. Tools and connectors are token-intensive, so they affect both the context window, which is the information Claude can work with in a single chat, and your usage limits, which govern how much you can use Claude over time.

Two habits help. Turn off the apps you've connected when a conversation doesn't need them. And when you don't need current information, ask Claude not to search the web. If you're polishing an essay you've already written, for example, you can switch off the connected apps and tell Claude to skip web search.